Blast radius and observability are the third and fourth questions in Anthropic's four-question agent risk framework, described by Deputy CISO Jason Clinton. The quick calculation for blast radius is scope times severity. Scope asks whether a bad actor or alignment incident had access to one file or the whole organization. Severity asks whether the result would be an anomaly, an annoyance, a data exposure or a true incident. Observability asks whether agent actions can be told apart from user actions and whether they land in the SIEM (security information and event management system).